**Q: My approval loop waits for `session.status_idle`, then reads the pending tool IDs from it. Sometimes it waits forever. What am I doing wrong?**

The idle event isn't a dependable trigger for confirmations. In the Claude API's beta Managed Agents sessions, a `session.status_idle` event's `stop_reason.event_ids` field can list the ID of a tool call awaiting confirmation, but that event can come much later, or never.

Take the ID from the tool use event itself. The `tool_use_id` in your `user.tool_confirmation` event is the `id` of the `agent.tool_use`, `agent.mcp_tool_use` or `agent.custom_tool_use` event you're answering. The event that needs an answer has its `evaluated_permission` field set to `ask`, so watch for that value on those three types.